The Claude add-in must be installed before Claude can be used in a Microsoft 365 app. Excel, PowerPoint and Word share one set of setup and plan availability guidance, titled "Work across Excel, PowerPoint, and Word." Claude for Outlook has its own listing and its own setup. Users whose add-ins are managed by an IT team should check with that team.